`PROMPTFOO_PYTHON` is the environment variable that overrides the Python binary used by Promptfoo, as explained in the claude-cookbooks summarization evaluation README. By default Promptfoo runs `python` in the user's shell, and a missing python binary produces a "python: command not found" error. The variable accepts either a path or an executable in PATH:

```
export PROMPTFOO_PYTHON=/path/to/python3.11
export PROMPTFOO_PYTHON=python3.11
```